**Design note: why Claude Tag goes to the risk owner**

*Context.* When a Claude Enterprise administrator evaluates a new Claude product, one required question is "Does it move risk?" A product moves risk when it extends Claude's reach in a new way: to a new class of data, to a new degree of autonomy, or to new people. A yes means consulting the risk owner. This note applies the test to Claude Tag, the Slack surface in beta on the Team and Enterprise plans.

*The behavior that matters.* Inside a Slack channel, Claude does not act as the member who tagged it. It has its own identity and holds the access attached to the channel's scope. As the beta stands, the person talking to Claude makes no difference to that access, so everyone in the channel has the same capability through Claude.

*The consequence for guests.* If a guest is in the channel, someone outside the organization stands in front of Claude's channel-scoped access. That is reach to new people, which is one of the three kinds the risk test names. Claude Tag's default is to block Claude in any channel with a guest present.

*One organization's resolution.* Pluto, Claude Academy's example organization, answered yes to the risk question. It left the guest-channel block at its default and kept Claude Tag off for its regulated group, Payments & Trust, and its risk owner signed that choice. Pluto had also limited the rollout to units already working in Slack threads, and its spend owner set Claude Tag's limits next to the caps already in place.